Nkechi Wright changed some application code and adjusted a GitHub Actions workflow to match. After she ran `/ship` in Claude Code to open a pull request, the session printed `Not in the commit:` followed by the workflow file. A file such as `CLAUDE.md` can be listed the same way.

The listed file isn't part of the commit, and she adds it to the pull request herself. The order matters: she waits until the pull request is open, then commits the file on the pull request's branch. After that she pushes from her shell, replacing `<branch>` with the branch's name:

```bash
git push origin <branch>
```

Naming the remote and branch is the right form here, because `/ship` sets no upstream for the branch.